`claude_code_runner_deleted` is a Compliance API activity, returned by `GET /v1/compliance/activities`, recording that a self-hosted Claude Code runner was forcibly removed from its pool. Sessions assigned to that runner were returned to the pool queue. The exception is a session that had already been requeued repeatedly, which was marked stuck instead of being requeued again. The activity carries `runner_id`, such as "ccrunner_01HX...", and an optional `runner_pool_id`, such as "ccpool_01HX...".